Not every user can generate a Developer API key for the Claude API. The user's role has to allow it, and an organization admin can also switch key creation off. When the Claude Console shows the **Create key** button as disabled, or doesn't show it at all, these two restrictions are the ones to check.